**How to change instructions and tools mid-conversation on Claude Opus 5.6**

Rewriting the `system` prompt or the `tools` list partway through a Messages API conversation is a problem on Claude Opus 5.6. When a request sends back a thinking block, the API verifies that `system`, `tools` and the messages preceding that block are unchanged. This is the prefix check, and failing it produces a "bound to a different conversation" 400 error by default. Express each change as an addition to the history instead.

1. **New instructions.** Leave the original prompt alone and append a message with `role: "system"`. This works on supported platforms. Claude Opus 4.7, 4.6, 4.5, 4.1 and Claude Sonnet 5 don't support these messages, so if your code runs on one of those models, make this change at the moment you switch to Claude Opus 5.6.

2. **A different tool set (beta).** Add or remove tools in a system message rather than editing `tools`, and include the beta header for your platform.

3. **MCP servers (beta).** With the MCP connector, the tools can change without any edit in your code. If the tool list isn't pinned, a change to a server's tools can fail the check. Pin the list to guard against that.

The first two patterns have a second benefit: both keep your prompt cache hits.

Finish by running the prefix check test on Claude Opus 5.6 to catch any edit you overlooked. A team on Claude Opus 5.5 can begin the test there, but that run leaves out progress updates (the `thinking` blocks holding text between tool calls) and MCP tool lists, so it doesn't replace a run on Claude Opus 5.6.